A chat interface that measures how long users wait for the first byte may record slower starts on requests that were refused and then answered by a second model. If the requested model declined before producing any output, the time spent on that declined attempt is part of the measurement. The retry happens inside the same Claude Messages API call, through server-side fallback, the beta feature controlled by the `fallbacks` field.